**The `extensions` capability field in MCP**

The `extensions` field is where Model Context Protocol (MCP) clients and servers advertise the extensions they support. Each side places it within its own capability declaration. The keys are extension identifiers in the format `{vendor-prefix}/{extension-name}`, and each value is that extension's settings object. A server supporting the UI extension declares:

```json
"capabilities": {
  "tools": {},
  "extensions": {
    "io.modelcontextprotocol/ui": {}
  }
}
```

Here `io.modelcontextprotocol` is the vendor prefix used by official extensions.